A board member at a rural literacy charity, Devon, hears that the executive director wants to bring in an AI-trained fellow from a technology company's program. Before the vote, he asks what the program is trying to achieve and whether it would pull the charity away from its mission.

The program is Claude Corps, Anthropic's 12-month fellowship that places early-career fellows inside nonprofits, and its goal has two parts. The first is to amplify the work that nonprofits are already doing. The second is "to equip the next generation of talent to put AI to work for the greater good." Anthropic explains the need this way: many nonprofits want to do more with AI, but not all of them have the resources or support to realize its benefits on their own. The first part bears on Devon's worry, since it centers on work that the charity does today.